**Getting Anthropic Sans to load in an MCP App**

For an MCP App widget in Claude to display Anthropic Sans, it has to be allowed to fetch the font files from `https://assets.claude.ai`. Calling the TypeScript helper `applyHostFonts` injects the host's `@font-face` rules, but the files also need that origin allowlisted on the UI resource registered with `registerAppResource`. The setting is the `resourceDomains` array under `_meta.ui.csp`:

```ts
csp: { resourceDomains: ["https://assets.claude.ai"] }
```

Add other entries with care: each origin in this array is also placed in `script-src` and `style-src`, which means it must be trusted to serve executable code.